Resumable Messages have one required beta header on the Messages API:

```http
anthropic-beta: resumption-2026-10-08
```

The feature lets a long assistant turn pause and continue in a later request with a resumption token. It is in beta on select models, and on the Claude API these are Claude Opus 4.8 and Claude 5 and later models. Beta headers in general give access to experimental features and new model capabilities before those become part of the standard API.